**Q: I was out for a week. Could Claude catch me up from my email, meetings, and Teams chats?**

It can, once you've connected a work or school account through Claude's Microsoft 365 connector. In Outlook email, Claude searches threads and accesses message content and metadata, filtering by date, sender, subject, and other criteria, so you could ask for last week's messages from a particular client. In Outlook Calendar, it reviews meeting summaries, attendee information, and content, which helps with meetings you missed. In Teams, it accesses chat messages and channel discussions where you are a participant, and it can find decisions made across those conversations.